**Q: The C# runner hands me `message` in the loop. How do I turn it into something `PushMessages()` can put back in the history?**

Rebuild it as a `BetaAssistantMessageParam`. In the C# SDK's beta tool runner for the Claude API, each content block of the yielded response exposes its JSON through `block.Json`. Collect those values into an array, serialize the array to a JSON element, and wrap it in `BetaMessageContentParam`:

```csharp
var assistantTurn = new BetaAssistantMessageParam
{
    Content = new BetaMessageContentParam(
        JsonSerializer.SerializeToElement(
            message.Content.Select(block => block.Json).ToArray()
        )
    ),
};
```

Pass it as the first argument to `runner.PushMessages(...)`, followed by the tool result you built. You need this step because pushing messages makes the runner skip its own append. Do it only when the stop reason is `tool_use`.